Claude Models on Google Cloud (Anthropic managed) supports Resumable Messages, a beta feature (header `resumption-2026-10-08`) in which a stopped turn can return a resumption token that a later request sends to continue it. On this platform a request can end after 30 minutes. The server timeout, meaning how long the API works on one request, defaults to 60 minutes, so the 30-minute ending arrives first. A request cut off this way carries no resumption token.